A developer migrating a game-testing harness has updated how it reads Claude's requests, but the function that builds replies is untouched. It still sends back results in the old shape, and she is considering attaching other kinds of content to them.

Replies need a change as well. In the `computer_toolset_20260801` version of Claude's computer use tool, each action, such as `screenshot` or `left_click`, is a member of a toolset, and Claude's `tool_use` blocks carry the toolset's name. Every `tool_result` that answers a member call must echo it by including this field:

```json
"toolset_name": "computer"
```

The content of those results is restricted: a result may contain only `text` and `image` content. A screen capture goes back as an image, and a status message from the harness goes back as text. She should add the field in the shared reply function so that every computer action's result includes it.